An insurance-adjuster training simulator bundles each practice case into one Claude API call: a stack of damage photos, a long policy document and the trainee's full chat so far. Big cases return HTTP 413.

This is Request Too Large, error type `request_too_large`. It has two causes: the request body exceeds the maximum size, or the image data is too large. It is not retryable, so the input has to shrink before it is sent again. Each part of the bundle has a matching remedy:

- Photos: compress or resize them.
- Chat so far: truncate the conversation history.
- Policy document: split it into chunks.

One related failure looks similar but has another code. Input that goes over the model's context window returns a 400 `invalid_request_error` with the message `prompt is too long`, and not a 413.